`applies_to_all_workspaces: true` is one of two values that satisfy the workspace requirement on a request creating a Workload Identity Federation (WIF) federation rule through the Claude Admin API. The other is `workspace_id`, which enables the new rule in that one workspace as it is created. A create request has to contain one or the other. A federation rule (`fdrl_...`) binds an OIDC issuer to a service account so that matching JWTs can mint tokens acting as that account.